**Choosing a `group_by[]` dimension for skill analytics**

Claude Enterprise organizations can split results from the beta Get Skill Usage endpoint (`/v1/organizations/analytics/skills`) along three dimensions. Each one adds a field that is otherwise absent from the rows.

**To see which product a skill runs in, group by `product`.** Rows then carry `product`, one of the canonical Cost & Usage names: `chat`, `claude_code`, `cowork`, `office_agent`, or `chat_cowork_unified` (Chat and Cowork unified, which puts Cowork's features inside claude.ai chat). For an `office_agent` row, look in `office_metrics` for the per-surface breakdown.

**To compare teams, group by `rbac_group_id`.** Rows gain a tagged RBAC group identifier of the form `rbac_group_...`, spelled as the spend-limits API spells it. When name resolution is available, `rbac_group_name` accompanies it. The name is null for a deleted group or one whose name could not be resolved, so join and store on the id. A user is attributed to every group they held during each covered UTC day, and grouped rows can therefore sum above organization totals.

**To see individual adoption, group by `user_id`.** Only then does each row include the tagged `user_...` identifier.

The product dimension does not carry over uniformly to the other Claude Enterprise analytics endpoints:

| Endpoint | Product values |
|---|---|
| `/plugins` | `cowork`, `claude_code`, `chat_cowork_unified`, the only surfaces with plugin attribution |
| `/artifacts` | `chat`, `claude_code`, `cowork`, `chat_cowork_unified`, the surfaces that create artifacts |
| `/apps/chat/projects` | None; `product` in `group_by[]` or `filter[]` is rejected |